**Promotion, rollback, and pins in a Plugins API release pipeline**

The Plugins API, available to Claude Enterprise organizations only, separates storing a plugin version from serving it. The served version is the one members receive. Pinning a plugin keeps members on one chosen version, so that each later upload is stored without being served. This pipeline pattern applies to organization-owned plugins in a `manual` marketplace.

One request handles both directions of change. To promote a build, send its version ID:

```
POST /v1/organizations/plugins/{plugin_id}

{"served_version_id": "<the new version's ID>"}
```

A rollback uses the same endpoint and body, with the ID of an earlier version.

The request belongs in every pipeline run, including runs that promote nothing. In that case the pipeline names the version it wants served, even when members already have it. Every request that succeeds sets the pin through the API again and cancels any wait. The ID for such a run must come from the pipeline's own records. The plugin's current `served_version_id` is an unsafe place to get it, because that field might point to a version someone saved in claude.ai.

The pin's guarantee has a boundary. Uploads from your own pipeline are always held back. A version that an administrator saves in claude.ai is not always held back.

Access is a separate matter from serving. A served version is not thereby available to members. A plugin created through the API takes its installation setting, which controls who can use it, from its marketplace's default. That default is `not_available` until someone sets a different one.